**Why some requests may finish after a batch is canceled in the Claude API**

Canceling a Message Batch in the Claude API does not necessarily halt every request at once. Requests that are already in progress and cannot be interrupted may be completed by the system first, and the cancellation is finalized afterward. This interval begins when cancellation is initiated, through the Cancel a Message Batch call shown here, and the batch's state during it is named `canceling`.

```
POST /v1/messages/batches/{message_batch_id}/cancel
```